# From event payload to affected workspaces: two Admin API lookups

With organization webhooks (beta, Claude API), a customer-owned storage event identifies a bucket and little else. It gives neither the cause nor the workspaces:

```json
{
  "type": "event",
  "id": "whe_2b7e9d4c1a6f8035e2d9b6c3a0f51e84",
  "created_at": "2026-12-02T06:41:19.305127Z",
  "data": {
    "type": "external_storage.failed",
    "id": "estrg_01SDCCSbTxrXDpWc1phhtcfK",
    "organization_id": "org_011CZkZBj9RsYd3wNcHvKq6t"
  }
}
```

Acknowledge the delivery with a `2xx` status before doing either lookup. Both lookups need the `anthropic-beta: efs-2026-10-01` header.

**Lookup 1: the bucket.** Put `data.id` in the path, and authenticate with an Admin API key or an `org:admin` token.

```http
GET /v1/organizations/external_storage/estrg_01SDCCSbTxrXDpWc1phhtcfK
anthropic-beta: efs-2026-10-01
```

The same request follows `external_storage.recovered`. It runs no test against the bucket. It reports a stored outcome: `status.healthy` tells whether the bucket passed the most recent check that reached a result, and `status.last_checked_at` gives the time of that check.

**Lookup 2: the workspaces.** List workspaces with `include_default=true`. In each one, compare the `external_storage_id` fields under `inference_data_privacy` with `estrg_01SDCCSbTxrXDpWc1phhtcfK`. The workspaces that match are the ones the failure affects.

**Don't assume that events alternate.** A bucket that keeps failing doesn't trigger a fresh `external_storage.failed` at each daily check, so a quiet day isn't a sign of recovery. Either event can also be missed. A handler might therefore see two failed events with no recovery between them, or a recovered event that no failed event preceded. Running lookup 1 on every storage event handles all of these orders, because the decision rests on `status.healthy` and not on the previous event.